# Questions and Answers on the ZoomInfo Connector for Claude

**What is it?**
It is ZoomInfo's entry in the Claude marketplace. The connector puts ZoomInfo's verified B2B (business-to-business) intelligence on companies and professionals inside Claude conversations. The listing sums up its purpose in four short lines: "Find prospects. Research accounts. Enrich buyers with verified B2B data. Act on intent signals."

**How much data can be searched?**
ZoomInfo's listing gives two figures: 100M+ companies and 500M+ professionals. Users search them with natural language. The listing adds that job changes and employment history can be tracked.

**How many tools does it have, and which handle search and enrichment?**
There are 21 tools in all. Five of them cover search and enrichment for contacts and companies. On the contact side they are `search_contacts` and `enrich_contact`. On the company side they are `search_companies`, `enrich_company` and `enrich_company_signals`.

**Can it suggest targets, or does it only answer searches?**
It does suggest them. The connector finds lookalikes of a user's best customers. It also returns ML-ranked contact recommendations, meaning recommendations ordered by machine learning, tuned to prospecting, deal acceleration or renewal motions.

**What can be done with the results?**
A user can save any result set as an audience in ZoomInfo, and the listing states that the purpose of that audience is activation.